**Is citations a first-party-only beta?**

*A teammate told me Claude's citations feature is experimental and only works on Anthropic's own API. We're moving to Microsoft Foundry. Do we lose it?*

You keep it, and your teammate is wrong on both points. Citations, which returns the passages in your documents that support Claude's claims, has stable status, and every active Claude model supports it. It is stable on each of these platforms:

- Claude API
- Amazon Bedrock, including bedrock-runtime
- Claude Platform on AWS
- Claude Models on Google Cloud, both Anthropic managed and Google managed
- Microsoft Foundry

Supported models include `claude-opus-5-6`, `claude-sonnet-5-6`, `claude-haiku-5-5` and `claude-haiku-4-5-20251001`.